**Q: Is it true that Anthropic's compliance-check skill looks for a separate UK document when a DPA involves UK personal data?**

Yes. If UK personal data is in scope, the Data Processing Agreement (DPA) checklist in the compliance-check skill of Anthropic's legal plugin checks that the UK International Data Transfer Addendum is included.

Two related items sit alongside it under international transfers. One is a completed transfer impact assessment, which the checklist looks for when data is transferred to countries without adequacy decisions. The other is supplementary measures that address the gaps identified in that assessment, and these can be technical, organizational or contractual. The skill notes that it does not provide legal advice and that regulatory requirements change frequently, so current rules should be verified with authoritative sources.